A self-hosted Agent Proxy is a proxy that you run inside your own network for Claude Tag, the second generation of the Claude app in Slack. It carries the outbound traffic of sessions in a self-hosted environment. The similar name can mislead: Agent Proxy, the network layer that injects credentials into Claude's outbound requests, is a separate thing, and Anthropic runs it for Anthropic-hosted environments.